# Claude API features that pass ZDR but fail HIPAA readiness

Anthropic rates each Messages API feature twice: once for zero data retention (ZDR, covering Legacy ZDR and the beta Enterprise Frontier Safeguards arrangement, EFS ZDR, rated for `api.anthropic.com` only) and once for HIPAA readiness. Several features earn the first rating without the second.

**Stateless server-side helpers.** The advisor tool (`advisor`) returns the advisor model's output in the response and keeps nothing afterward. The tool search tool (`tool_search`) looks through the request's tool definitions in memory on each call. Threshold compaction (`context_management`) round-trips its results statelessly through the response. All three are ZDR eligible, and none is HIPAA eligible.

**Web access.** The browser use tool (`browser` toolset) is client-side, so Anthropic neither runs browser actions nor retains page content beyond standard API handling. HIPAA readiness doesn't cover it, although requests containing it are not blocked. The web fetch tool (`web_fetch`) has the same pair of ratings. Its `web_fetch_20260209` and later versions also lose ZDR eligibility by default, because their dynamic filtering relies on code execution; `"allowed_callers": ["direct"]` on the tool disables the filtering. Publishers might retain fetched URLs and request metadata under their own policies.

**Sub-features of eligible features.** Thinking and adaptive thinking qualify for both arrangements, but thinking titles (`display: "titles"`) qualify for ZDR alone. A HIPAA-enabled organization that sends the `thinking-display-titles-2026-12-01` beta header receives a 400 error. Cache diagnostics (`diagnostics`) is not HIPAA eligible and is only "Yes (qualified)" for ZDR: prompts and outputs are not stored, but a fingerprint of cryptographic hashes and token-count estimates is kept briefly for comparison with the next request.

Organizations with HIPAA readiness must keep protected health information out of features rated "No". Under Legacy ZDR, a "Yes" reaches a Covered Model (30-day retention by default) only if the organization qualifies.